**Claude Desktop on a Claude apps gateway: sign-in and model access**

Claude Desktop, once connected to a Claude apps gateway, signs the developer in through the gateway's identity provider using the same browser SSO step as the Claude Code CLI, and then fetches its configuration from the gateway. The per-group model access rules that govern the CLI govern Claude Desktop too. Sign-in is not shared: someone who uses both clients signs in to each one separately. The connection requires Claude Code v2.1.203 or later on the gateway server and a policy opted in with a `desktop` key.